**Worked example: a setup call that half succeeds**

An administrator sets up a new Slack channel for Claude Tag through the Claude API's beta Set Up Slack Channel endpoint. The first request includes `settings.environment_id`, which selects the environment that Claude's sessions run in, and the value is mistyped.

The response is HTTP 404 with the error code `slack_channel_set_up_environment_not_found`. The identifier named no Environment within the organization's reach, and the request had already set the channel up by that point. The channel now exists with every setting unset, including the valid ones sent alongside the bad value, and the error's `details.slack_channel_id` holds its identifier. The related code `environment_not_found`, also a 404, reports the same unknown Environment without saying that the request set the channel up.

A different refusal would have left the same state. When the request sets the channel up and `settings` is then refused, the endpoint answers HTTP 400 with `slack_channel_set_up_settings_refused`, and the channel again stays set up with nothing set.

Because the endpoint returns the existing channel for one that is already set up, and applies `settings` as an update does, the administrator repeats the call without the bad field:

```bash
curl https://api.anthropic.com/v1/organizations/claude_tag/slack_channels \
    -H 'Content-Type: application/json' \
    -H 'anthropic-version: 2026-10-21' \
    -H 'anthropic-beta: experimental-claude-tag-2026-10-21' \
    -H "Authorization: Bearer $ANTHROPIC_API_KEY" \
    -d '{"slack": {"channel_id": "C0456EFGH", "workspace_id": "T0123ABCD"}, "settings": {"enabled": true, "instructions": "Keep replies short."}}'
```

The body identifies the channel by Slack's identifiers under `slack`, turns Claude on with `enabled`, and gives it one instruction.